**For a test, I want to predict whether my MCP tool's response gets moved to a file. Should I run it through a tokenizer first?**

Skip the tokenizer and count characters. Claude Managed Agents offloads a tool output to a sandbox file when it exceeds 100,000 characters. The figure of roughly 25,000 tokens is only an approximate equivalent, since the threshold itself is measured in characters.

Your test needs no setup for this, because offloading is automatic and requires no configuration. The same rule covers the built-in agent tools in `agent_toolset_20260401`, such as `bash` or `grep`, along with MCP tools. Past the threshold, the agent gets a truncated preview plus the file path and can `read` the full content.